A biology undergraduate has learned that thousands of DNA differences are linked to disease and wonders who is working out what those differences actually do inside the body. Professor Joseph Powell of the Garvan Institute of Medical Research described his research as addressing that challenge: how the genetic differences between people functionally act to cause disease. Powell said the knowledge can guide the right therapies to patients and, "most importantly," accelerate how new targets for drug development are identified. His team built the resource for this by generating genomic information on individual cells from tens of thousands of people, which he said comes to hundreds of terabytes of data. Powell said the team was using AI tools to accelerate the analysis of that data.